A controller at a crypto fund inherited accounting rules written by her predecessor and wants to know where transactions land today before changing anything. The tres-erp-rule-suggestions skill, part of the TRES Finance plugin for Claude Code, covers this in Step 1.5. The skill guides users through ERP rules, which map each transaction to accounting entries. Once Claude has fetched the organization's data, the skill tells it to offer a presync report, an export that shows how the current rules map transactions to accounts and surfaces any gaps. The suggested wording opens with "Would you like me to export a presync report?" and explains that the user can give a start and end date or export all-time. The step is marked optional but recommended, so the export runs only if the controller agrees.